Real-time image analysis, contextual understanding and mobile-centric use cases on the go are what Anthropic said users get by sharing visual material with Claude from a mobile device. The input can be an uploaded file, a newly taken photo, or a photo already in the user's library. Anthropic called this feature "Vision capabilities" when, on May 1, 2024, it launched the Claude iOS app.